`group.tags.claude_project.<tag key>` is the path to a project tag's value in a Usage and Cost Analytics API row, and `group.claude_project_id` holds the claude.ai project's ID. A project tag is a label on a project, and reports by it are in beta for Claude Enterprise organizations. Since some rows have no tag value, Python SDK code falls back to empty dictionaries while looping over the `rows` that `client.beta.organization.analytics.cost.list` returns:

```python
for row in rows:
    tags = row.group.tags or {}
    cost_code = tags.get("claude_project", {}).get("cost_code")
    print(f"{row.group.claude_project_id}, {cost_code}: {row.cost.amount}")
```